About 90% agreement on clear-cut cases is the reference point for a model-based grader in a Claude API eval. A result far under it sends the judge prompt back for revision, and its scores should not guide changes until then. The figure comes from comparing the judge's verdicts with independent human labels on a few dozen cases. Without it, a careful owner has no basis for believing a taste metric scored by a judge. An LLM judge validated this way, with the agreement reported, is calibrated against human labels.